Treating AI as a default assumption, and redesigning a development process around that assumption, is one topic of a talk at Code with Claude. The person who explains how the redesign was done is the tech lead of MG-DX, and the talk is the session on CyberAgent and its adoption of AI agents such as Claude Code.